**Which component talks to Claude when MCP is used?**

In an application that combines Claude with the Model Context Protocol (MCP), one component has to send Claude the user's question, the available tools and later the tool results. That component is not the MCP server, whose part is to provide and run tools. It is not the MCP client either, which passes protocol messages to the MCP server. The requests to Claude are made by your application's own server, which is also where the MCP client lives.